**Glossary: Anthropic's planning and review tools for security**

These entries reflect Anthropic Deputy CISO Jason Clinton's July 21, 2026 description of how Anthropic secures its software development lifecycle.

**PSR (project security review) application.** A simple Claude Opus-powered web application, one of the security team's first automations. Its input was a project design document. Its output, from analysis against the MITRE ATT&CK framework, was potential vulnerabilities and suggested mitigations.

**Internal knowledge index.** The resource later connected to the PSR application, giving deeper context on organization-wide policies, past decisions and related systems. According to Clinton, this single enhancement saved the majority of the AppSec (application security) team's time.

**Claude Code skill for context.** A further addition that allowed Claude to fan out and capture more context wherever it lived.

**"Connect security agents to organizational context."** Clinton's enduring principle for the Plan stage. Context already lives in chat threads, prior reviews and the codebase, and as the planning cycle compresses it is more effective to bring agents there than to demand detailed documentation at stages that may have stopped needing it. He adds that agents need context beyond the code in either case.

**`/security-review`.** A generally available command, and the productized form of the security team's internal review workflow. It works in three parts: finding where potential attacker-controllable input enters, scanning for suspicious links, and verifying what it found.

**CLAUDE.md instruction before a PR.** The team's starting arrangement at the Code stage, in which a CLAUDE.md file told the agent to run `/security-review` as its final step before opening a pull request.